Before approving a junior developer's choice of sessions at Code w/ Claude 2026, a team lead, Oksana, asked a practical question: what would he actually bring back? For the workshop "Ship your first Managed Agent," led by Anthropic's Koki Yoshida, the session description named three things.

The first was a running agent, since the workshop had attendees build an incident-investigator agent on Anthropic's Managed Agents platform. The second was "the mental model for the server-side loop." The third was a roadmap to production features of Managed Agents "like subagents, vaults, and memory." Oksana noticed the wording on that last item: the description promised a roadmap to those features, while the hands-on work it listed was defining an Agent, Environment, and Session, streaming events, and wiring up custom tools.